**Bedrock and Vertex AI model fallback in Claude Code**

Bedrock and Vertex AI sessions in Claude Code gained a fallback in version 2.1.285 (September 29, 2026). When an admin removed access to the default model, the session switched to an older available model of the same tier instead of failing, and session titles and summaries fell back with it. The Bedrock and Vertex start-up model checks also began remembering models the account cannot use for up to a day, where they had been re-checked on every launch.